Six principles govern the written aesthetic statement that Claude prepares before making a piece of visual art under one of Anthropic's skills. They are named visual philosophy, minimal text, spatial expression, artistic freedom, pure design and expert craftsmanship. The statement they apply to is called the design philosophy, and the list appears under the heading "ESSENTIAL PRINCIPLES" in the `SKILL.md` file of canvas-design, published in the anthropics/skills repository on GitHub.